Which beta header goes with getting notified when an agent starts running, goes idle or reaches its budget? Those notifications come from webhooks in Claude Managed Agents, a feature with beta status, so a beta header is required. The list of required beta headers for webhooks holds a single entry, and the value ends in a date: `managed-agents-2026-04-01`.